**I assumed the `configure` part of the Instagram plugin for Claude only walks you through the first setup. Does it do anything after that?**

It does more than the first setup. In the Instagram plugin from the Claude marketplace, `configure` has three jobs. It explains how to connect an Instagram account to Claude through the plugin's connector, which is the included Instagram connector that connects to `mcp.lia.im`. It checks whether the account is connected, so it can answer that question if you are unsure of your status. It also covers disconnecting. The component is meant for moments when a user asks to set up, connect or configure the connection.